**Checking an older install before extending Claude Code**

A teammate showed Hana a Claude Code session with the current git branch displayed above the prompt, and Hana wants the same thing on her workstation. She set up Claude Code on that machine a long time ago and doesn't remember which release it has.

What she saw was a mod, a Claude Code plugin whose JavaScript or TypeScript entry file has functions that Claude Code calls when events happen. Creating a mod requires Claude Code v2.1.287 or later, whether she asks Claude to write it or writes it herself. Before she starts, Hana runs this in her shell, not at the Claude Code prompt:

```bash
claude --version
```

If the number is 2.1.287 or higher, her version meets the requirement. A lower number means she needs a newer Claude Code first.